**Q: I want Claude to work with an outside service and some of our data, but I dread hand-writing all those tool schemas. Is there a standard for this?**

Yes, the Model Context Protocol (MCP) addresses exactly this. MCP is a protocol for connecting Claude to external services and data sources without manually writing tool schemas. It has two sides. An MCP server exposes capabilities in the form of tools, resources, and prompts, and an MCP client consumes them. Claude reaches the outside service or data through that client-server arrangement, so the hand-written schemas you are dreading are the part of the job MCP removes.